**Q: Our team runs Claude Code through Vertex and has several MCP tools set up. Has anything been done about prompt caching for people like us?**

Two releases apply to that setup. Claude Code 2.1.86 improved the prompt cache hit rate for Bedrock, Vertex and Foundry users. It did so by removing dynamic content from tool descriptions.

Earlier, Claude Code 2.1.84 made global system-prompt caching work when `ToolSearch` is enabled, and that includes users who have MCP (Model Context Protocol) tools configured. So the 2.1.86 change concerns your provider, and the 2.1.84 change covers your MCP tools if `ToolSearch` is enabled.